SEP-414, the Model Context Protocol (MCP) proposal created on 2025-04-25 for OpenTelemetry trace context in `_meta`, names two related proposals. SEP-2028 builds on SEP-414 for forwarding `_meta` values to HTTP headers. SEP-1788 concerns reserved keys in `_meta`, and SEP-414 said that it should be updated with `traceparent`, `tracestate` and `baggage` once SEP-414 is implemented.